Whether Claude is reached through Claude Platform on AWS, Microsoft Foundry, the Claude API or Claude Models on Google Cloud (Anthropic managed), an application can have the server briefly hold its conversation and upload only what is new on each turn. All four list the capability as beta. It goes by the name message threads and uses the beta header `message-threads-2026-08-12`.